A ceramicist is planning a Saturday glazing workshop. She needs to know who is coming, and she wants people to pay when they sign up instead of on the day.

One skill in the Paperform plugin for Claude handles both needs in a single form. It is named event-registration-with-payment, and it builds an event or workshop registration form that collects attendee details and takes payment. The plugin's listing in the Claude marketplace says to use it for requests such as "registration form with payment".

She tells Claude, with the plugin added, that she wants a registration form with payment for her workshop, and she describes the details she needs from attendees. The skill builds the form and then publishes it after confirmation, so publication depends on her agreeing to it.